When a customer gives a vague answer, a survey records it as given, while an AI interviewer can follow up. That difference is the approach described in the Claude marketplace listing for Perspective AI. Each participant has a real conversation with the AI interviewer, and the output has two parts: quotes from the person and the structured data that backs those quotes. The listing presents these AI-moderated conversations as Perspective AI's way of running customer research.